Compliance Settings is a singleton resource in the Claude API: every organization has exactly one of them. Because there is only one, the beta organization endpoint `GET /v1/organizations/compliance_settings` addresses it without an identifier. The path ends at `compliance_settings`, with no ID segment after it, and the request returns the one Compliance Settings object of your organization.